Zero contacts and zero deals is what a brand-new HubSpot portal returns, and that result is misleading: each attempt to match a contact or deal comes up empty and looks like bad data. The risk is that a logging run ends up populating the CRM before the owner has set it up. "An empty portal is a setup question, not a resolution problem," says the gotchas reference of Anthropic's `crm-autopilot` skill (small-business plugin), which directs Claude to look at the counts first as its Step 3.